**Q: I'm pretty new to Telnyx, and my knowledge base embedding job came back only partly done. If I ask the Telnyx AI plugin about it, will it just rerun the whole thing?**

It won't start another task. The relevant skill in the Telnyx AI plugin, found in the Claude marketplace, is `embedding-status`. That skill works on a Telnyx knowledge base embedding task that already exists and explains what its status means. Partial success, the state you describe, is explicitly among the statuses it covers. Along with the explanation, `embedding-status` recommends the next diagnostic check to perform, and it does so without launching a new embedding task.